Voicemail transcripts at a plumbing company go to the Claude API one at a time, each returning a two-line summary for the dispatcher. The owner's developer heard that requests can skip resending earlier content and hopes that will speed the summaries up.

It will not. A message thread lets each call after a conversation's first send only its new messages, and this task has no second call. A thread cannot move a one-call task, nor a wait measured on a task's first call. It also cannot help code that rebuilds the conversation history, because it suits history that only grows. Even in a multi-turn chat, short prompts typically give an effect too small to tell.

For the summaries, the developer should look at other latency changes, such as removing the parts of the prompt that the task doesn't use.